On an airline check-in project, a Ruby developer needs to tell apart two cases: a traveler who has no seat preference, and a request where the seat question was never addressed. She considered adding a fake "none" value to the seat list.

In the Anthropic Ruby SDK, adding `nil?: true` to any field of an `Anthropic::BaseModel` schema makes it accept `nil`. Combined with `required` and `optional`, this gives four patterns:

- `required :field, Type` must be provided and cannot be nil.
- `required :field, Type, nil?: true` must be provided but can be nil.
- `optional :field, Type` may be omitted but cannot be nil if provided.
- `optional :field, Type, nil?: true` may be omitted or be nil.

The second pattern fits her seat field:

```ruby
class Passenger < Anthropic::BaseModel
  required :name, String
  required :seat, Anthropic::EnumOf[:window, :aisle], nil?: true
  optional :bags, Integer, nil?: true
end
```